# Worked example: chat bubbles in the Claude Desktop app's Code tab

This JavaScript mod for Claude Code, named `bubbles`, puts each message in a rounded bubble and sets a serif font. A mod is a plugin with a manifest, a `hooks.json`, and a code file. Message styling needs Claude Code v2.1.329 or later in the Code tab. The terminal, the VS Code extension, and the mobile app display messages unstyled.

```javascript
const style = {
  Text: { fontFamily: ['serif'], fontSize: 15, lineHeight: 22 },
  UserMessage: { backgroundColor: '#1d5fd1', color: '#ffffff', radius: [18, 18, 4, 18], padding: 12 },
  AssistantMessage: { backgroundColor: '#e9e9ec', color: '#1c1c1f', radius: [18, 18, 18, 4], padding: 12 },
}

export function register(on) {
  on('session.start', async ($, e, next) => {
    try {
      await $.theme.set({ style })
    } catch (error) {
      $.ui.log(error.message)
    }
    return next(e)
  })
}
```

The `session.start` hook applies the style. If `$.theme.set` rejects it, the `catch` block puts the error message in the transcript.

`backgroundColor`, `radius`, and `padding` are box properties, a group that also includes `borderColor`, `borderWidth`, `shadow`, `fill`, and other padding such as `paddingTop`. The four `radius` values run top left, top right, bottom right, bottom left, so your bubble has its tight corner at the bottom right and Claude's at the bottom left.

## Run it

1. Save the code as `~/.claude/skills/bubbles/hooks/register.js`, and save `.claude-plugin/plugin.json` and `hooks/hooks.json` in `~/.claude/skills/bubbles/`.
2. Turn off every other mod that calls `$.theme.set`, since each call replaces the whole theme.
3. Start a new local session in the Code tab and send a message.

Your message shows in a blue bubble and Claude's reply in a light gray one, both in serif. Moving the `bubbles` directory out of `~/.claude/skills/` and starting a new session removes the style.